**For a postmortem, I need to say whether model overload is what ended last night's workflow run. Will the run's final error tell me?**

Not by itself. In Claude Managed Agents (beta), a thread of a workflow run fails when its `session.error` of type `model_overloaded_error` or `model_rate_limited_error` has `retry_status.type` set to `exhausted`. If the workflow, the program your agent wrote to run many agents, lets that failure end the run, the run ends with `program_error`. That error doesn't name the cause, and a broken workflow rule can end a run with the same error.

The evidence is in the events of the failed threads. Find the session's threads with the run's `workflow_run_id` and read the events of the ones that failed.